**Q: SOCKS proxy, or a URL with username and password in it: does either work for the Claude Desktop on 3P proxy setting?**

Neither one does. The managed-configuration key `egressProxyUrl` (Proxy server URL in the app) sends the app's and the agent's traffic through an HTTP proxy, and it rejects two kinds of value. The first is a SOCKS proxy. The second is a URL with embedded credentials, meaning one that has `user:pass@` in it. Give the key the URL of an HTTP proxy with no username or password inside. The key exists since version 1.44121.1 and can be set only in an MDM profile or the local configuration file.